# Worked example: giving a support team a second plugin in Slack

An administrator at a Claude Enterprise organization wants Claude to load one more plugin in the support team's Slack channels. Those channels use a Claude Tag Bundle, the object that supplies Claude's tools in the channels and workspaces where it is attached. She uses the Python SDK and the Claude Tag API, which is in beta (header `experimental-claude-tag-2026-10-21`) and limited to Claude Enterprise organizations. Her Enterprise Admin API key is in `ANTHROPIC_API_KEY`.

The Bundle plugins endpoints offer a get and an update. Since an update overwrites the full list, she reads first and sends everything back with the new ID appended:

```python
import anthropic

client = anthropic.Anthropic()
bundle_id = "capp_011CZkZjLP1cWxj5EtMmdgbq"

current = client.beta.organization.claude_tag.bundles.plugins.retrieve(bundle_id)

result = client.beta.organization.claude_tag.bundles.plugins.update(
    bundle_id,
    plugin_ids=[*current.plugin_ids, "plugin_01Mr2wP7sU3aJ8vX5cY6nS9t"],
)

for plugin_id in result.plugin_ids:
    print(plugin_id)
```

A plugin that someone added in claude.ai between the two calls would be dropped, so the read has to be fresh.

Each step leans on a different scope. Finding the ID of a plugin that her organization published needed `read:plugins`. The `retrieve` call needed `read:claude_tag`. The `update` call needed `write:claude_tag` and nothing more: that one scope suffices to add a plugin.

What the update sets in motion is larger than a list edit. Once the plugin is added, its hooks and MCP servers run in the sessions that use this Bundle, and the update can end a running session in such a channel and start a new one in its place. Anyone with a `write:claude_tag` key can therefore put code into Claude's Slack sessions, so she treats the key as a sensitive credential and keeps the number of people holding it small.